**Q: I'm new to Claude plugins, and a friend told me the Uber one only shows UberX prices. Did she get that right?**

She was mistaken. The Uber plugin for Claude shows the ride options that are available for a trip, and its marketplace listing names UberX, UberXL, Comfort and Black as examples. UberX is just one of those four. For the options it shows, the plugin gives pricing, estimated arrival times and product details, so the result contains more than a fare. The listing introduces the four product names with "such as", which makes them examples of what can appear and not a complete catalog of Uber's ride types.